makebox-horoshop-manager is a component of Store Manager for Horoshop by MakeBox, a plugin in the Claude marketplace. According to the listing, it runs a seller's own Horoshop (Хорошоп) online store from chat. It reviews the day, processes orders and tracking numbers, keeps prices, stock and the catalog in order, and prepares sales and purchase lists.